The Chat SDK × Claude Managed Agents quickstart in anthropics/claude-quickstarts needs Node 22.9 or later and Anthropic auth, which can be an API key or a single run of `ant auth login`. Claude can handle the installation when asked from inside the project directory:

```bash
cd managed-agents/chat-sdk
claude "walk me through setting up the Chat SDK and Claude Managed Agents"
```

Given that prompt, Claude reads the quickstart's `skill.md` file and drives the whole setup.